**How Claude gets a background task's output in Claude Code v2.1.277 and later**

When Claude needs to see what a background task has produced, it reads that task's output file using the `Read` tool. Earlier releases had a dedicated tool for fetching output from running or finished background tasks. Its name was `TaskOutput`, with `BashOutput` accepted as a second name for it. That dedicated tool was taken out in Claude Code v2.1.277, so agents built with the Python Agent SDK on that version or newer no longer have it.